`suppress_notification` is a parameter accepted by both the approve and deny endpoints for spend limit increase requests in the Claude Enterprise Spend Limits API. An increase request is a member's ask for a higher spend limit. Set the parameter to `true` when your own system tells the requester about the decision. In the Python SDK it is written as `suppress_notification=True`:

```python
client = anthropic.Anthropic()

increase_request = client.beta.organization.spend_limits.increase_requests.deny(
    "slir_01AbCdEfGhIjKlMnOpQrSt", suppress_notification=True
)
```